A developer runs a tutoring chatbot on the Claude API, and every request begins with the same long system prompt and curriculum notes. She suspects she is paying full price for that repeated text and wants to know the most she could save before changing any code.

Prompt caching fits, and the number she needs is its savings ceiling, meaning the upper limit on what the change could save. She starts by isolating the spend on input that is both shared and byte-stable across requests. That text is the would-be cached prefix. She then re-bills that spend at the cache-read rate of the model the chatbot uses. The rate is a fraction of the base input price and differs by model, so she looks it up on Anthropic's Pricing page for her own model instead of borrowing a figure from another one.